The prototype of a board-game night organizer lives at a free subdomain that its hosting service handed out. Its creator wants any Claude user to log in and plans to enter that address as the homepage.

That address won't pass. Before an OAuth app for Sign in with Claude (in beta) is published, its homepage has to be on a domain of the developer's own, and a hosting service's shared domain doesn't count. So he needs his own domain first. He then sets the homepage in the Claude Console, either in the **Prove your domain** step of the checklist on the app's page or on the **Appearance** tab.

He also needs the ability to edit that domain's DNS records, since publishing can ask for a record proving control. The exception is a domain that his organization has already proven.